**Seeing a requester's live spend while a request is pending**

Someone looking at a spend limit increase request that is still `pending` may want live spend information about the person who asked. The Claude API supplies it in the same call that fetches the request. For as long as the request stays `pending`, retrieving it with `GET /v1/organizations/spend_limit_increase_requests/{spend_limit_increase_request_id}` brings back a live summary for the requester at the period of the request. The Get Spend Limit Increase Request response carries this information in the field `spend_summary`.